**Tried `request_id` on a caught Claude API error in TypeScript and it isn't there. Does the TypeScript SDK not expose it?**

It does, under a different spelling: `requestID`. The request ID is the unique value the Claude API sends in the `request-id` header, and each Anthropic SDK names the accessor on its error in its own style:

| SDK | Accessor on the error |
| --- | --- |
| TypeScript | `requestID` |
| Python, Ruby | `request_id` |
| Go, C# | `RequestID` |
| Java | `requestId()` |
| PHP | `getRequestID()` |
| Rust | `request_id()` |

These names apply when the API returns an error response. For a request that succeeds, you read the ID from the response instead.